`managedSourcesBehavior`, `parentSettingsBehavior` and `policyHelper` are Claude Code delivery keys that only a managed source can set. `managedSourcesBehavior` decides whether Claude Code applies one managed source or composes every one of them. `parentSettingsBehavior` decides whether host-supplied parent settings merge under the managed policy. `policyHelper` is an executable that computes managed settings at startup. User and project settings files can't set any of them.